Claude Haiku 4.5 has two listed identifiers in the Claude API: the alias `claude-haiku-4-5` and the dated full ID `claude-haiku-4-5-20251001`. The alias is the recommended one to use. The model is Active, with a context window of 200K tokens and a maximum output of 64K tokens. Its live limits can be read through the Models API in the Python SDK.

```python
m = client.models.retrieve("claude-haiku-4-5")
m.max_input_tokens  # context window
m.max_tokens        # max output tokens
```